**Blaming the model for a sluggish tool**

A developer sees that runs of a Claude agent take a long time and considers switching models. The delay might equally come from a database lookup tool that answers slowly, and a total for the whole episode can't show which explanation is right. Recording timing, tokens and cost at every model call and every tool call makes the two cases distinguishable. That record is the per-call breakdown that agentic evals require.